How many tables does a search index need to hold an employee's work with Claude? A developer at a publishing house first planned one table for questions and one for answers, then wondered where the files Claude read and the commands it ran would go. The Compliance API on Claude Platform, whose session endpoints serve Claude Enterprise organizations only, defines the unit to model. A session is a single conversation with Claude. Its transcript is the sequence of user prompts, assistant responses, and tool calls and results in that conversation. The index can therefore keep one record per session and an ordered list of entries beneath it, with room for tool calls and tool results as well as prompts and responses. An editor's three separate Cowork conversations become three sessions with three transcripts.